**403 that mentions a blocked host: must I move the call out of the sandbox?**

A teammate told me every 403 in a `limited` Claude Managed Agents sandbox means relocating the call. Mine names a specific host as blocked. Same thing?

**Answer:** No, that is a separate error. Claude Managed Agents (beta) has a set of sandbox-restriction errors that the Claude API returns, with messages like `The organization that sent this request is not allowed from this sandbox.` Those are solved by moving the call out of the sandbox. A 403 that names a blocked host is not among them. For that one, review the networking configuration of the cloud environment and check which hosts it allows.